**`thread_not_found` in Message Threads (beta)**

`thread_not_found` is the `error.details.error_code` on the 404 that the Claude Messages API returns when it can't continue a message thread, the short-lived server-side copy of a conversation. The error doesn't say why. Causes include expiry 5 minutes after the thread's last request and a previous turn that was never stored. To recover, replay: send the full conversation from your own copy in a new create request, with `system`, `tools`, the `message-threads-2026-08-12` beta header and this field:

```json
"thread": {"type": "create"}
```